**Where does effort go in a Messages API call? I tried thinking of it as a top-level `effort=` argument in Python.**

It sits one layer down, inside `output_config`. Effort is the setting for how many tokens Claude spends on a response, and the Claude Messages API takes it as the `effort` key of that parameter. With the Python SDK, a request to `claude-opus-5-6` at `high` looks like this:

```python
import anthropic

client = anthropic.Anthropic()
prompt = "Should a team of 6 engineers split its monolith into microservices?"

response = client.messages.create(
    model="claude-opus-5-6",
    max_tokens=16000,
    output_config={"effort": "high"},
    messages=[{"role": "user", "content": prompt}],
)
```

To try another level, change the string in `output_config` and leave the remaining arguments alone.